**Making the MCP Inspector's Events webhook receiver reachable**

For an MCP server to reach the Events webhook receiver in the MCP Inspector's web client, the Inspector needs to know its public base URL, typically the address of a tunnel you have started. You can supply either the bare base or a value ending in `/webhooks/events`, since that suffix is added only when missing. The setting can come from `MCP_WEBHOOK_PUBLIC_ADDRESS`, but the command-line form, `--webhook-public-address <url>`, overrides the variable. Only the web client defines that flag.